An app that adds, updates or deletes a digital signage content folder in Zoom Rooms needs `zoom_rooms:write:digital_signage_library_contents:admin` (or `:master`), and one that gets such a folder needs `zoom_rooms:read:digital_signage_library_contents:admin` (or `:master`). These are the OAuth scopes given in the Zoom plugin's granular scopes reference in anthropics/knowledge-work-plugins, which lists no folder-specific resource for Digital Signage and covers signage folders with `digital_signage_library_contents`.